Lena builds an onboarding script that sets Claude up in a new Slack channel and sends its settings in the same request. One run returns an error, and she needs to identify the channel that the request set up so she can follow up on it.

The beta Claude Tag organization API defines three error detail objects for Slack channel set-up, one for each of these codes:

- `slack_channel_set_up_environment_not_found`
- `slack_channel_set_up_settings_conflict`
- `slack_channel_set_up_settings_refused`

All three include `slack_channel_id`, a string that identifies the channel the request set up and starts with `slch_`. Lena reads that field whichever code appears. It matters for `slack_channel_set_up_settings_refused` (HTTP 400), which means the request set the channel up and `settings` was then refused, so the channel stays set up with every setting unset.